Libraries is an admin permission area in Claude Enterprise custom roles. Viewing it shows the organization's plugins and skills, marketplaces, publish requests, and connectors. Managing it lets a member add, edit, and remove organization-shared skills, plugins, and connectors. The Manage level also includes directory management, which covers submitting and managing directory listings. This access reaches only members whose role is set to "Custom."